**Weak and stronger designs compared: an eval for a developer-support agent**

The table contrasts design choices in an eval for an agent, built on the Claude API, that helps programmers with a software library. An eval consists of cases, gold answers (expected results) and a grader.

| Area | Weak design | Stronger design |
|---|---|---|
| Escalation, refusals, tool use | Only cases where the behavior should happen | Cases where it should happen and cases where it should not |
| Labeling reports as bug or not-a-bug | Accuracy alone | Precision, recall and specificity |
| Diagnose-and-fix cases | Prompt supplies the investigation | Prompt supplies the symptom only |
| Questions about library versions | Gold answers of unknown age | A known date of last verification |

**Row one.** Whatever an eval rewards gets optimised. If it tests escalation in one direction only, tuning pushes in that direction only. Refusals and tool use follow the same pattern, as does search, so each behavior needs both kinds of case.

**Row two.** When a classification-style eval contains positives and negatives, accuracy by itself is the weaker metric. Precision is the share of flagged items that are truly positive, recall is the share of positives found, and specificity is the share of negatives correctly left unflagged.

**Row three.** "Install fails on my laptop after upgrading" is something a user would plausibly report. The agent receives that much and has to fetch the rest.

**Row four.** Library versions are live facts, like prices, dates and API responses. A gold answer that was right at writing time can go stale, and a stale key fails a model whose answer is correct now. Ask when each such key was last verified.